**Q: Am I right that matplotlib copes with values below zero, so the claude-tag-data-viz graphing skill doesn't need a special helper for them?**

Yes. The graphing skill in the claude-tag-data-viz plugin notes that matplotlib handles negative values, and it names no helper from its `chartkit` library for that case. It does ask Claude for two follow-ups. The first is to check that the y limits include the negative values. The second is to add a zero line when bars go both ways, some above zero and some below. The skill gives separate advice for interactive HTML charts drawn with Recharts, whose y domains default to starting at zero: negative data there needs an explicit `domain` on the YAxis.